**`phone_code_sent` and `phone_code_verified`**

`phone_code_sent` and `phone_code_verified` are the activity types for phone verification in the feed that the Claude API serves at `GET /v1/compliance/activities`. `phone_code_sent` records that a user requested a phone verification code. `phone_code_verified` records that a user successfully verified their phone code. Besides `type`, both contain an `actor` and the optional fields `id`, `created_at`, `organization_id` and `organization_uuid`.